**Worked example: following one org service through the activity feed**

An engineer wants the timeline of the org service `external:my-service` and reads it from the Claude Compliance API with `GET /v1/compliance/activities`. Four activity types are relevant, and each carries the name of the service in `service_name`, which serves as the join key.

```
GET /v1/compliance/activities?activity_types[]=service_created&activity_types[]=service_deleted&activity_types[]=service_key_created&activity_types[]=service_key_revoked
```

Suppose the earliest matching record looks like this, with the required `actor` and several optional fields left out for brevity:

```json
{
  "type": "service_key_created",
  "key_name": "build key",
  "service_name": "external:my-service",
  "is_service_created": true
}
```

The feed logs `service_key_created` when a new org service key is created. In this record, `key_name` is the key's human-readable name and `service_name` is the service that owns the key. The value `true` in `is_service_created` reports that the org service was implicitly created in the same request as the key. The record may also include `scopes`, the scopes granted to the key, and `service_key_id`, the new key's ID. Both are optional.

This boolean matters for the start of the timeline. The `service_created` type is logged when an org service is explicitly created, so the engineer checks two places for the origin of a service: a `service_created` record, or a key creation whose `is_service_created` is `true`.

Later, the key is revoked. The feed logs `service_key_revoked` with `service_key_id`, the tagged ID of the revoked key, and `service_name`. If the creation record included its `service_key_id`, the engineer can compare the two IDs.

The timeline closes with `service_deleted`, which is logged when the org service is deleted.